A startup's chief of staff has a departed founder's revenue workbook and a blank chat box. "Explain this and add next year" feels too thin, but she isn't sure what else to write.

The example prompt in Claude Academy's use case "Understand and extend an inherited spreadsheet" offers a shape to copy:

1. Direct Claude to the documentation that exists, there a Legend tab and some cell comments.
2. Ask how the tabs connect, what particular formulas actually do (seasonality adjustment and CAC Payback in the example), and what important logic is undocumented.
3. Request visual elements such as data bars on margins or a growth-from-baseline column.
4. Request comments on complex formulas.
5. Ask for the extension, following the original author's patterns.

She uploads the workbook and substitutes her own formula names and dates.